One copywriter managing 600 pieces of content is among the headline numbers Anthropic reports for a customer that uses Claude for brand work. A second reported result concerns reach: brand consistency held across thousands of touchpoints worldwide. Both outcomes come from Anthropic's case study on brand.ai, a small North American company whose AI-powered brand management platform runs on the Claude Platform.